`echo` is the route name that the proxy config assigns to the sample server in the MCP tunnels quickstart for Claude Platform (research preview):

```yaml
routes:
  echo: http://hello-mcp:9000
```

In the value, `hello-mcp` is the Docker Compose service that runs the sample MCP server and 9000 is its port. With the stack running, Claude calls that server at `https://echo.<your-tunnel-domain>/mcp`, where the placeholder stands for the tunnel's Domain from the Claude Console.